**Worked example: reading one thread from List Session Threads**

Suppose that List Session Threads, a beta endpoint of Claude Managed Agents, returned the thread `sthr_011CZkZVWa6oJjw1rgXZpnBt` from the example response. Four questions can be answered from that one object.

*What is it, and where does it belong?* The `type` is `"session_thread"`, the `status` is `"idle"`, and `session_id` is `sesn_011CZkZAtmR3yMPDzynEDxu7`. Both `created_at` and `updated_at` hold timestamps, while `archived_at`, `parent_thread_id` and `workflow_run_id` are null. The nested objects are `agent`, `stats` and `usage`.

*Which agent runs it?* The `agent` object has `type: "agent"`, the id `agent_011CZkYqphY8vELVzwCUpqiQ`, the `name` "Researcher" and `version` 1. It also carries a `description`, a `system` prompt, empty `mcp_servers` and `skills` arrays, and an `execution_identity` of `{"type": "service_account"}`. Its `model` object names `claude-opus-5-5` as the `id`, with `effort` set to `{"type": "low"}`, `speed` set to `"standard"` and an `inference_geo` field.

*How are its tools set up?* The `tools` array has one entry:

```json
{
  "configs": [],
  "default_config": {
    "enabled": true,
    "permission_policy": {
      "type": "always_ask"
    }
  },
  "type": "agent_toolset_20260401"
}
```

*What has it used?* The `usage` object shows 0 for `input_tokens`, `output_tokens`, `cache_read_input_tokens` and `active_seconds`. Under `cache_creation`, both `ephemeral_1h_input_tokens` and `ephemeral_5m_input_tokens` are 0. The `server_tool_use` object counts 3 `web_search_requests` and 0 `web_fetch_requests`. The `list_cost` object has the `currency` `"USD"` and the `amount` `"2500"`, which is a string and not a number.